# Splitting a self-hosted sandbox project into tickets

A platform team is moving an agent's tool execution onto its own hosts with Claude Managed Agents self-hosted sandboxes, a beta feature. The agent keeps notes in a memory store and looks up parts in an inventory system that an internal MCP server fronts. The *worker* is the team's process that claims sessions and runs tool calls. The lead breaks the work into four tickets.

**Ticket 1: Choose how workers run.** The candidates are an always-on worker, workers triggered from webhooks, and one sandbox per session. The team selects the third so that every session starts in a sandbox of its own.

**Ticket 2: Choose the launcher.** Per-session sandboxes can be started by a spawn script, by the SDK poller, or by the Helm chart on Kubernetes. This team runs no cluster, so the ticket compares the script with the poller.

**Ticket 3: Support memory stores.** Anthropic stores the memory stores, and the sandbox holds a copy for the session. The acceptance criteria follow the jobs involved: prepare the host, configure sync, handle read-only stores, and handle conflicts. The ticket also notes that `memory_store` is the only resource type that these sessions accept, and that a `file` or `github_repository` resource causes a 400 error.

**Ticket 4: Expose the inventory tools.** The worker can serve custom tools, including tools from an MCP server inside the network. Wrapping the inventory server this way avoids an MCP tunnel, which is the other route to a private MCP server. The team's own scripts can be served as custom tools from the same worker.